Escaped quotation marks are piling up in a C# warranty-claims tool for an appliance maker. The developer wrote the expected JSON layout as one long string and finds it painful to edit whenever a field changes.

For structured outputs, where Claude's response follows a JSON schema sent with the request, the Claude C# SDK wants a dictionary. `JsonOutputFormat.Schema` is a `Dictionary<string, JsonElement>`, and each key is a JSON Schema keyword. `JsonSerializer.SerializeToElement` converts ordinary C# values, so `"properties"` can be an anonymous object and `"required"` a string array:

```csharp
var format = new JsonOutputFormat
{
    Schema = new Dictionary<string, JsonElement>
    {
        ["type"] = JsonSerializer.SerializeToElement("object"),
        ["properties"] = JsonSerializer.SerializeToElement(new
        {
            appliance = new { type = "string" },
            has_receipt = new { type = "boolean" },
        }),
        ["required"] = JsonSerializer.SerializeToElement(
            new[] { "appliance", "has_receipt" }),
        ["additionalProperties"] = JsonSerializer.SerializeToElement(false),
    },
};
```

Adding a required field now means one new line in the anonymous object and one more name in the array. Every object in the schema needs `additionalProperties` set to `false`.